Every Monday, Dr. Okafor re-explains her plant genetics project to an AI, skims journal alerts by hand, and wonders whether the latest model is worth trying. She will take a course only if it leaves her with working tools.

In AI Fluency for Scientists (beta), a Claude Academy course, learners build three things, and each matches one of her chores. The first is a workspace where Claude already knows her research, so she can stop explaining it. The second is an agent, an AI setup that carries out a handed-over workflow, which finds the new papers in her field and reports to her every week. The third is a five-task benchmark, a repeatable test that shows whether a new model is better at her own work.